At month end, Aisha, a bookkeeper for a subscription box business, has a short list of orders where she cannot tell whether the money went through. The business takes payments with Checkout.com, and she needs to know where each of those payments stands before closing the books.

The Checkout.com plugin in the Claude marketplace, which its listing calls the Checkout.com MCP, includes this under "INVESTIGATE PAYMENT OPERATIONS". The listing's wording is: "Query payment data and statuses, and review your payment operations."

Aisha can therefore ask in natural language about the data and status of the payments on her list, and review the business's payment operations more broadly. The lookups run against the Production account, and the listing marks that access as read-only.